**Timeline: how the ticket-deflector skill handles a refund request**

Anthropic's Small Business plugin, kept in the GitHub repository anthropics/knowledge-work-plugins, includes a skill called ticket-deflector. The skill comes with a worked example, `reference/examples/respond-refund-request.md`, built on made-up sample data. In it, a customer writes that a product arrived damaged and asks for a full refund, and the business owner forwards that email with the instruction "answer this customer." The example shows the forwarded email first and numbers the events after it from Step 2 to Step 8.

- **Step 2, PayPal lookup.** Claude finds the transaction matching the customer's email address. The result lists the transaction ID, amount, date, status and whether a refund has already been issued.
- **Step 3, HubSpot lookup.** The customer's contact record supplies the lifecycle stage, the number of prior orders and any notes.
- **Step 4, draft.** With both lookups finished, Claude writes a reply and presents it to the owner for review.
- **Step 5, draft approval.** The owner approves the text, in this case with no edits.
- **Step 6, refund approval.** A separate prompt asks the owner for permission to issue the refund through PayPal.
- **Step 7, send and log.** The reply goes out via Gmail, and a note is added to the customer's HubSpot contact.
- **Step 8, report.** The owner receives a single line confirming three actions.

That closing line reads:

> Reply sent to Sarah M. · Refund of USD 64.00 issued (PP-3847-XXXX) · HubSpot note logged.

It covers the sent reply, the refund with its amount and transaction ID, and the logged note.